**How `--catalog` and `--config` combine**

`--catalog` (a writable server list) and `--config` (a read-only session file) carry the same meaning in all three Model Context Protocol (MCP) Inspector clients: web, CLI, and TUI. The two flags are mutually exclusive, and every client rejects a command that passes both, in an identical way. Neither flag can be combined with an ad-hoc target, meaning a single server named directly as a positional command or a URL.